**When does the top-level `worktree` object show up in Claude Code's status line input? I sometimes get the object but no branch.**

Claude Code includes `worktree` only while the session is in a worktree session. The object's fields are `name`, `path`, `branch`, `original_cwd` and `original_branch`. For hook-based worktrees, `branch` and `original_branch` may be missing even though the rest of the object is there, which would account for what you're seeing.

It is a different thing from `workspace.git_worktree`, which is populated whenever the current directory is inside any linked git worktree. Read the branch with a fallback so the status line copes with a missing object or a missing field:

```bash
jq -r '.worktree.branch // empty'
```